**Repeat approvals keep failing and no tokens arrive**

Each time the customer approves, your code exchange answers `invalid_grant`, the existing connection doesn't change, and you still lack new OAuth tokens. In Linked billing (beta) on Claude Platform, that is the expected result when a connection already holds both `billing:attribution` and `offline_access` and the customer approves that same pair. Further approvals of the pair won't help while the connection stands. To obtain tokens, unlink the customer first, then have them link their Claude organization again.